**Q: Surely Lyft chose Claude for its support assistant on accuracy scores alone? Personality sounds like a nice-to-have.**

That's mistaken. Lyft did test response accuracy when it compared AI models, but Anthropic's case study says the personality dimension proved decisive. The company needed an AI that felt like Lyft, meaning confident and capable but also warm and genuine. The team was determined to avoid building what Elyse Hovanesian, Lyft's Product Lead for AI in Support, called "a dreadful chatbot that no one wants to interact with." Tone and brand persona were therefore evaluated alongside accuracy, and Hovanesian said Lyft found Claude models best for its needs on both counts.